# Audit checklist for MCP library maintainers: 2026-07-28 types and safety

A library that implements the Model Context Protocol (MCP) encodes the specification in its types and validators. This checklist covers four changes from the 2026-07-28 revision, measured against the previous revision, 2025-11-25.

**Capability types**
- Confirm that the type for `ClientCapabilities` has an `extensions` field.
- Confirm the same for `ServerCapabilities`. The revision added the field on both sides to support optional extensions that go beyond the core protocol.

**Schema validation (SEP-2106)**
- Remove any allowlist that rejects valid JSON Schema 2020-12 keywords in `inputSchema` or `outputSchema`, since every such keyword became permitted.
- Widen the type of `structuredContent` so that it accepts any JSON value.
- Review how the validator resolves `$ref` and how it limits work on composition keywords. The revision added resolution requirements for the first and resource bounds for the second.

**Tracing (SEP-414)**
- Make sure that the library can carry `traceparent`, `tracestate` and `baggage` as keys in `_meta`. The revision documented these keys as the conventions for propagating OpenTelemetry trace context.

**File resources**
- Locate every helper that maps a `file://` resource to a location on disk.
- Verify that each helper sanitizes the path. A server that serves `file://` resources MUST do this to prevent directory traversal attacks, in which a crafted path reaches files outside the intended directory.
- Add a test that uses parent-directory segments such as `..` and expects the request to be refused.